### "Pull the plug first" is wrong here?

*Fifteen years of incident response taught me to take the box offline first. Why would a compromised Claude Enterprise MCP tunnel differ?*

Because of who stays connected. If you stop your tunnel stack while the tunnel is still active, an attacker's tunnel client could be the only one connected to it.

The order is fixed: the Owner archives the tunnel, which closes its connections, and you stop the stack only after that. Once the Owner confirms the archive, stop immediately. The stop commands cut open calls, and the response accepts that cost. While waiting for the archive, save the logs, spending 1 minute at most.